Family historians using a genealogy assistant click a footnote about a ship's manifest and land on a parish register. The developer numbers only the records that her archive lookup tool returns, and forgets the family summary that she sends with the first question.

Both kinds of record travel to the Claude Messages API as `search_result` blocks, which are citable pieces of content. Each `search_result_location` citation names its record through `search_result_index`, one count across the whole request that starts at 0 and follows order of appearance. Blocks in user messages and blocks inside a `tool_result` share that count. This Python function builds the matching list from messages held as dictionaries with list content:

```python
def all_search_results(messages):
    found = []
    for message in messages:
        for block in message["content"]:
            if block["type"] == "search_result":
                found.append(block)
            elif block["type"] == "tool_result":
                found += [b for b in block["content"] if b["type"] == "search_result"]
    return found
```

The cited record is `found[citation["search_result_index"]]`.